**Our team is careful about not committing credentials. Do we still need to go looking through our repos for Claude API keys?**

It is still recommended. Developers often commit plaintext API keys inadvertently, and accidental exposure in public code repositories is among the most frequent causes of key leaks.

Check your source control repositories regularly for secrets that were committed by accident. This practice, called secret scanning, belongs in your development workflow as a recurring step. Done regularly, it lets you catch and prevent the accidental exposure of Claude API keys and other sensitive information in your code repositories.